**We're a Claude Console organization. A teammate added the flagged-messages scope to their token, so they should be able to pull flagged messages now, right?**

The scope is half of it. For a Claude Console organization, calling the Claude API's beta Compliance API endpoint `GET /v1/compliance/review/items/{item_id}` takes an OAuth token that carries the `flagged_messages:read` scope, and the identity behind that token must hold the Admin role. That identity can be either a user or a service account, but the Admin requirement applies to both. If your teammate isn't an Admin, have an Admin user, or a service account with the Admin role, obtain the token with `flagged_messages:read` and make the call.